**Q: Our logs show a Claude API stream whose final `stop_reason` was `"refusal"`. Did the connection drop, or did we hit a length limit?**

Neither. That value marks a streaming refusal: streaming classifiers stopped the response because of a possible policy violation. The word "possible" matters, since the value tells you the classifiers intervened over a potential violation. Your client can recognize the case by checking whether `stop_reason` equals `"refusal"` when the stream ends.

For context, message streaming is the Messages API feature that delivers a response incrementally, as server-sent events, while Claude is still generating it. A streaming refusal is one way such a stream can end.